**Q: I've built retry logic in clients for years and prefer it. Any real reason to let Anthropic's servers handle Claude refusals instead?**

Request count is the reason. After a refusal, server-side fallback gets you an answer in one request. Client-side fallback, the beta SDK middleware that retries a refused request on models you list, needs two: the refused call and the retry. So when server-side fallback is available to you, it is the better choice. The SDK middleware has its place when you call Claude through an SDK and the API can't perform the retry for your model or platform. Check whether server-side fallback covers your model and platform first, and use the client-side version if it doesn't.